**Worked example: one bug in Canopy**

This example follows a single issue through the fields defined by the Canopy build plan (`prompts/canopy/BUILD_PLAN.md` in Anthropic's archived repository anthropics/riv2025-long-horizon-coding-agent-demo). Canopy is a JIRA-like project tracker.

**Creation.** A team member files a Bug, one of five allowed types beside Story, Task, Epic and Sub-task. Canopy generates its key, here "CAN-123". The reporter writes a summary, mandatory and capped at 255 characters, picks High from the scale Highest, High, Medium, Low, Lowest, and estimates 3 story points, inside the permitted 0.5 to 100.

**Placement.** Because it is a Bug, it can join an epic through `epicId`, the optional link for Stories, Tasks and Bugs. A Sub-task split from it would use `parentId` instead. Setting `sprintId` schedules it, and `sortOrder` holds its manual position in the backlog or a column. A two-hour estimate is stored as `timeEstimate` 120, since that field and `timeSpent` count minutes.

**On the board.** The issue's `status` references a column, for example "in-progress". Each column has a `statusCategory` of todo, in_progress or done, a `sortOrder`, and optionally a `wipLimit` (work-in-progress limit) and a color. The project may own several boards, named "Board" by default, each with an optional JQL-like `filterQuery` and a `swimlaneBy` value of none, assignee, epic or priority.

**The record.** Moving the card from "todo" to "in-progress" fits an activity log entry with action "status_changed", the acting `userId`, the changed field, `fromValue`, `toValue` and a timestamp. To find such bugs again, the user can save a filter holding a JQL-like query, share it with all users or mark it favorite; a null `projectId` makes it global.